**Q: We have a mix of Windows laptops, Macs and a few Linux boxes, and our MCP server starts with a different command on each. Can one Claude Desktop entry cover them all?**

One entry can, using `platformOverrides`. Claude Desktop v4.29.0 (2026-10-27) added it to local, remote and web search entries of the managed `managedMcpServers` key. It gives the entry a different command, arguments, environment or helper on Windows, macOS or Linux. Any setting that you leave out of an override keeps the entry's own value.

Two cautions apply. A mistake under any operating system drops the server on every device, so an error in the Linux override also removes it from Windows and macOS. Releases before v4.29.0 use the entry's own settings on every device, whatever the overrides say.